To call Claude from Apple's Foundation Models framework, a developer uses the API already used for Apple's on-device model. That shared interface is made possible by a Swift package, in beta, which Anthropic's changelog announced on June 9, 2026. The name of the API that serves both Claude and the on-device model is `LanguageModelSession`.